A nonprofit that fails to show up in Claude's search results may still be found with a different query: its EIN (Employer Identification Number), an acronym or alternate name, or wider search terms. Where the organization is registered matters as well, since coverage is strongest for US-registered nonprofits. IRS-registered 501(c)(3) organizations and US grantmaking foundations are especially well covered by the Candid connector, the beta integration available on paid Claude plans.